Ingrid produces a remote podcast through a page that uses the Zoom Video SDK for Web. A guest has plugged in a headset, but sound is still going through the laptop's built-in hardware, and the page has no way to change it.

A device menu can be built from six methods on the Stream object, which `client.getMediaStream()` returns after joining. `getMicList()` and `getSpeakerList()` each return `MediaDevice[]`, the available microphones and speakers. `getActiveMicrophone()` and `getActiveSpeaker()` return the ID of the active device as a string, so the menu can show what is selected. When the guest picks something else, `switchMicrophone(micId)` or `switchSpeaker(speakerId)` makes the change.

```typescript
const mics = stream.getMicList();
const speakers = stream.getSpeakerList();
const activeMic = stream.getActiveMicrophone();
await stream.switchMicrophone(micId);
await stream.switchSpeaker(speakerId);
```